**Approving a Microsoft 365 action more than once in Claude Desktop**

Users who want to stop confirming every draft edit or file move can grant permission that spans multiple calls. Claude Desktop offers this from version 20.12914.0 for the write tools of the local Microsoft 365 connector, and it is known as an approval that lasts. The cost is that an email or other content Claude reads can prompt repeat use of the tool without anyone being asked. The option is never offered for the eight send tools (mail sending, event creation and updates, Teams posting) or for `outlook_set_vacation`, `outlook_respond_to_event` and `outlook_delete_event`, eleven tools in total.